A freelance developer is quoting a job for a manufacturer. The client wants technicians to ask Claude questions about thick maintenance manuals and assumes that "just send the relevant pages" is an afternoon's work. The developer needs to list what actually has to be built.

Sending only the relevant pages is Retrieval Augmented Generation (RAG), and its chunking approach comes with engineering work. It requires a preprocessing step that splits the documents into smaller pieces, called chunks. It also needs a search mechanism that finds which chunks are relevant to a given question.

A design decision belongs in the quote as well. There are many ways to chunk text, and the developer has to decide which approach is best for these manuals. All of this is more upfront work than including entire documents in prompts to Claude.